**Why the Mac users still see a sign-in**

At a game studio, producers on Windows PCs open Claude Desktop and find the asset-tracking connector ready. The artists on macOS and the build engineers on Linux still click to sign in, and Omar, the administrator, suspects a bad configuration.

This is the expected behavior. The **Auto-connect** switch (`oauth.autoConnect`), available in Claude Desktop 20.10192.0 or later for a managed MCP server whose **OAuth** setting is **Bring your own client**, signs the user in with the user's Windows account. It suits an identity provider that can sign a user in with no prompt on a Windows device. On macOS and Linux, users still sign in with a click.

Omar can leave the switch on for the Windows machines and tell the Mac and Linux staff to use **Add** or **Connect** as before.